Validity Engage is a plugin listed in the Claude marketplace. It connects Claude to the Validity Engage service so that three kinds of data can be retrieved: Inbox placement, Deliverability, and Competitor Intelligence & Inspiration. The connection is read-only, which means the plugin retrieves data and does not change it. According to its listing, the plugin does not currently support Pre-send QA.